Citations from Anthropic's corporate-legal plugin are all marked unverified unless a research tool is connected; once one is, they are checked against a current database. For that reason the user is advised to connect such a tool ahead of the first diligence extraction or written consent. Cowork users do so through Settings → Connectors, while Claude Code users grant authorization at the point a skill asks for it. Claude delivers this advice as the research connector prompt of the plugin's cold-start-interview skill.